Accepting the Claude Console's default can name the wrong list when a platform marks a customer for Enterprise Frontier Safeguards (EFS). The default is the newest version of Anthropic's eligibility list, which may not be the one used for the match. Whether the Organization Admin follows **Add user profile** on the User profiles page or turns on **EFS eligible** for a profile that already exists, a match made against an older version means choosing that version under **Eligibility list version**.